# Troubleshooting: Claude prompt caching reports zero writes and zero reads

**Symptom.** A Claude Messages API request sets `cache_control` to cache its prompt prefix and succeeds, but the `usage` object shows 0 for both `cache_creation_input_tokens` (tokens written to the cache) and `cache_read_input_tokens` (tokens read from it).

**Meaning.** Two zeros show that the prompt was not cached. The likely cause is length. When a prompt is below the model's minimum cacheable length, the API processes it without caching and returns no error, even though the prompt was marked.

**Find the fields in your SDK language.** Java and PHP call them `cacheCreationInputTokens` and `cacheReadInputTokens`. C# and Go call them `CacheCreationInputTokens` and `CacheReadInputTokens`.

**Compare the prompt with the model's minimum.**

| Models | Minimum tokens |
| --- | --- |
| Claude Fable 5.2, 5.1, 5; Claude Mythos 5.2, 5.1, 5; Claude Opus 5.6, 5.5, 5; Claude Sonnet 5.6, 5.5; Claude Haiku 5.5 | 512 |
| Claude Opus 4.8, Opus 4.1, Sonnet 5, Sonnet 4.6 | 1,024 |
| Claude Mythos Preview, Opus 4.7 | 2,048 |
| Claude Opus 4.6, Opus 4.5, Haiku 4.5 | 4,096 |

These values hold on the Claude API, Claude Platform on AWS, Claude Models on Google Cloud (Google managed) and Claude in Microsoft Foundry. A 700-token prompt meets the minimum on Claude Sonnet 5.5 and misses it on Claude Sonnet 5.

**A related symptom.** If the prompt is long enough but a burst of parallel requests gets no cache reads, check the timing. An entry becomes available only once the first response starts. Wait for that first response, then send the remaining requests.